"Raw values only" is a requirement in the S&P Global tear-sheet skill (GitHub repository anthropics/financial-services) about what its intermediate data files may contain. The files that capture S&P Global MCP tool results hold values exactly as the tools returned them. Margins, growth rates and other derived metrics are not to be pre-computed in them. That work is done in Step 3b, titled Calculate Derived Metrics, which runs after data collection is complete.